Claude Code keeps its app state, your account details, UI toggles, and your personal Model Context Protocol (MCP) servers in one file with no project-level version: `~/.claude.json`. On a machine where that file is absent, the `--version` and `--help` flags leave it absent. Starting a session brings it into existence, and so does running a subcommand such as `claude auth status`.